**Click-by-click, please: adding the Claude Console as a brand-new app in the Google Admin console, for Claude Models on Google Cloud (Anthropic managed).**

An administrator with the **Service Settings** privilege does the following:

1. Open **Security > Access and data control > API controls**.
2. Click **Manage App Access**.
3. Click **Configure new app** under **Configured apps**.
4. Enter this client ID and click **Search**:

   ```text
   713353885684-ipfv4m15r2hpjl35kb76napu1lghk3mc.apps.googleusercontent.com
   ```

5. Click the app in the results.
6. Choose the **Scope** (everyone or selected organizational units), then click **Continue**.
7. Choose **Access to Google data** (**Specific Google data**, **Limited** or **Trusted**), then click **Continue**. Pick **Trusted** only if you can't use the other two.
8. Review the settings and click **Finish**.

The change can take up to 24 hours to take effect.